Claude.ai already includes the example skills from Anthropic's anthropics/skills repository: the README says they are all available to paid plans. For using any skill from the repository, or for uploading custom skills, it directs users to the instructions in the support article "Using skills in Claude" on support.claude.com. Skills are folders of instructions, scripts and resources that Claude loads dynamically for specialized tasks.